**Three nested policy attributes for memory tool execution**

Three nested attributes express the permission policy for executing memory tools on a Managed Agents agent on Amazon Bedrock: `auto`, `always_ask` and `always_allow`. All are read-only, and none has any field listed inside it in the schema of the Anthropic Terraform provider (public beta). The same trio applies to individual `configs` entries and to the `default_config` object of `tools.memory_toolset_20261030`. In the `anthropic_beta_bedrock_agent` data source, the object that holds them is called `permission_policy`.

```text
tools.memory_toolset_20261030.configs.permission_policy.auto
tools.memory_toolset_20261030.configs.permission_policy.always_ask
tools.memory_toolset_20261030.configs.permission_policy.always_allow
tools.memory_toolset_20261030.default_config.permission_policy.auto
tools.memory_toolset_20261030.default_config.permission_policy.always_ask
tools.memory_toolset_20261030.default_config.permission_policy.always_allow
```